Some Model Context Protocol (MCP) servers can't be given a public endpoint, yet you may still need Claude to work with them. When a server has to stay inside your private network, the feature to choose is MCP tunnels, which carry Claude's access to such servers. On Claude Platform this feature is a research preview, while Claude Enterprise has it available.